**Redaction and stripping in the self-hosted Agent Proxy**

Claude Code's self-hosted Agent Proxy sends Anthropic a check for the requests that sessions make through it. An administrator who wants a header value left out of that check can either redact the value or strip the header. Query values can be redacted as well, though only on a best-effort basis. Three environment variables control this, and they differ in what each of three parties receives: Anthropic's check, the destination host, and the request hook, an optional executable named `request` that can block or answer a request before Anthropic checks it.

`SELF_HOSTED_AGENT_PROXY_REDACT_HEADERS` changes only the check. Anthropic sees each listed header carrying the placeholder `redacted-by-agent-proxy`, and both the host and the hook receive the true value.

`SELF_HOSTED_AGENT_PROXY_REDACT_QUERY_KEYS` does the same for query parameters. The check gets the placeholder for each listed parameter, as a best effort, and the host and the hook get the real value.

`SELF_HOSTED_AGENT_PROXY_STRIP_HEADERS` alters the request itself. The check learns only the header's name, and the header that the session sent is taken out of every request the proxy decrypts, so neither the host nor the hook gets it. A header that a saved credential sets still arrives at the host.

Redaction has boundaries. A forwarded request keeps its values unchanged, so when the destination is one of Anthropic's own hosts, the real values still reach Anthropic or the provider that serves the site. Neither redact setting covers request paths, and neither covers the GitHub traffic that the proxy relays, which goes to Anthropic with its values.